To keep its data current, the chat app that Beatriz inherited starts a background timer for every stored Model Context Protocol (MCP) result and re-requests it the moment its lifetime ends, even when nobody is using the app.

That design runs against the MCP specification, version 2026-07-28. Clients should not treat `ttlMs`, the server's time-to-live hint in milliseconds, as a polling interval that triggers automatic background refetches. The intended pattern is on demand: the client checks freshness when it needs the data and re-fetches only if the result is stale. Beatriz removes the timers and moves the check into the code path that reads, for example, the `tools/list` result. If her team later decides that polling is needed after all, the specification allows it only with safeguards: implementations that poll must apply jitter and backoff.